Under Anthropic's fsi-strip-profile skill (investment-banking plugin, anthropics/financial-services repository), converting every company profile slide to an image is mandatory, so that Claude can visually verify it. The conversion takes two commands: `soffice` turns the presentation into a PDF, and `pdftoppm` renders a page of that PDF as a JPEG.

```bash
soffice --headless --convert-to pdf presentation.pptx
pdftoppm -jpeg -r 150 -f 1 -l 1 presentation.pdf slide
```